An accountant who automates her spreadsheets with Claude Code installed the texting add-on on her Mac, sent a message, and nothing happened. She suspects a missing key or setting. The iMessage plugin needs no environment variables; what she skipped was the relaunch.

Installation happens inside a Claude Code session, so she runs `claude` first and then enters:

```
/plugin install imessage@claude-plugins-official
```

The server won't connect at this point. She has to exit the session and start a new one with the channel flag:

```sh
claude --channels plugin:imessage@claude-plugins-official
```

To check the result, she begins typing `/imessage:configure` in the new session and confirms that it tab-completes. The plugin also needs Full Disk Access for her terminal, which is granted as the first setup step.